**Glossary: terms for requests and responses in the Anthropic Python SDK**

**Message.** The parsed object that `client.messages.create(...)` returns from the Claude API. Its `content` holds blocks, each with a `type`.

**Raw response.** What `client.messages.with_raw_response.create(...)` returns. It exposes HTTP headers and other response metadata, so choose it when those are needed.

**`parse()`.** The method on a raw response that yields the `Message` a plain `messages.create()` would have given. Together with `headers`, it lets one call supply both:

```python
raw = client.messages.with_raw_response.create(
    model="claude-opus-5-6",
    max_tokens=1024,
    messages=[{"role": "user", "content": "Hello"}],
)
print(raw.headers.get("request-id"))
message = raw.parse()
```

**First text block.** The part of a reply that the `ConversationManager` pattern, a small class that stores chat history, saves as the assistant's turn. It is selected from a response like this:

```python
assistant_message = next(
    (b.text for b in response.content if b.type == "text"), ""
)
```

Blocks of other types and any later text blocks are left out. The second argument to `next` makes the result an empty string when the reply has no text block at all.

**Combined turn.** The result of putting two or more messages with the same role next to each other in `messages`. The Claude Messages API does not return an error for two consecutive `user` entries, or two consecutive `assistant` entries; it joins them into one turn.

**Mid-conversation system message.** An entry with `role: "system"` located after the conversation has started. It is permitted only on models that support it, and it is sent without a beta header.